**Q: A teammate told me the Zoom plugin's `/debug-zoom` skill cross-references the OAuth setup skill. Is that true, and does it point anywhere else?**

Your teammate is correct. The `/debug-zoom` skill, part of the partner-built Zoom plugin for Claude in anthropics/knowledge-work-plugins, lists three related skills, and `setup-zoom-oauth` is one of them. The plugin's README describes `/setup-zoom-oauth` as the workflow for choosing the auth model, scopes, and redirect flow for a Zoom app. The other two related skills are `debug-zoom-integration` and `design-mcp-workflow`. Note that `debug-zoom-integration` is listed as a separate skill from `debug-zoom`, even though the two names are similar.